**Q: First time running a Claude Cookbook notebook. How do I set up my machine for "Memory & context management with Claude Sonnet 4.6"?**

For this Python notebook, published May 22, 2025, create a virtual environment, activate it, install the dependencies, and copy the example environment file:

```bash
python -m venv .venv
source .venv/bin/activate  # macOS/Linux
# or: .venv\Scripts\activate  # Windows
pip install -r requirements.txt
cp .env.example .env
```

The activation command depends on your operating system, so run only the line that matches yours. Next, edit `.env` and add your `ANTHROPIC_API_KEY`, which you get from https://console.anthropic.com/. If you work in VSCode, select `.venv` as the kernel at the top right before you run the cells.